**Update Bundle: the later update wins**

Update Bundle, the beta Claude Tag endpoint at `POST /v1/organizations/claude_tag/bundles/{bundle_id}` in the Claude API, has a simple rule for two updates to one Bundle: the later of the two wins. If one call sets `display_name` to "Support" and a subsequent call sets it to "Support team", the Bundle ends up named "Support team". A Bundle is a named set of access that Claude can use in a Slack channel or workspace.